Asked how her company enforces its trademarks, an in-house counsel at a sportswear brand types one word: "aggressive." She is short on time and worries that a terse reply will trigger a long string of probing questions.

The setup interview she is in comes from the ip-legal plugin in Anthropic's claude-for-legal repository. Its cold-start-interview skill, which writes a profile of the user's IP practice, sets a limit for this case. When an answer is short, Claude may follow up once but is told not to drill. The skill's sample follow-up matches her situation: "aggressive — does that mean C&D on first sighting, or after a brief outreach?" C&D stands for cease-and-desist.

The skill's reason for stopping at one follow-up is that the question can always be asked later, when it comes up in a real review.